Auto mode became the starting permission mode for more Claude Code sessions on September 29, 2026, in version 2.1.285, bringing them in line with interactive ones. The change holds only where no permission mode has been configured and the session uses a third-party provider or has telemetry turned off; `--permission-mode` takes precedence. It covers Python Agent SDK sessions and runs of `claude -p`.